**Verifying the MCP servers that a client spawns locally**

When a Model Context Protocol (MCP) client spawns a server from a local binary or package, the integrity of that code can be in doubt: the artifact may be unsigned, its dependencies may be unpinned, or the package may be a typosquat. These risks, along with the ways a client can verify what it launches, belong to the supply chain and provenance area of the MCP Security Interest Group.